Six skills divide up Shopify support work in Chatway: replies (`chatway-ai-reply-assistant`), channel setup (`chatway-connect-channels`), customer history (`chatway-customer-context`), event callbacks (`chatway-real-time-events`), order questions (`chatway-shopify-orders`) and pre-purchase questions (`chatway-shopify-pre-purchase`). They come packaged with a Chatway connector that connects to `mcp.chatway.app`. The Claude marketplace plugin that bundles all of them is Shopify Customer Support by Chatway.